**Per-thread `usage` in a workflow run**

The `usage` reported by each thread is where the consumption of a dynamic workflow run shows up in Claude Managed Agents (beta). A run is a job the agent starts that works through its own threads, and every one of those threads reports its own `usage`. The run's events carry no usage figures. Model requests made by the run aren't accounted apart from the session: they count toward the session's usage and toward its budget.